**Turning off Claude's legacy memory for a whole organization**

An Owner or Primary Owner of a Team or Enterprise organization on Claude's legacy memory can stop memory from being used or generated for every user at once. Members then have no way to re-enable it on their own. The shutdown does not reach Claude products that keep their own memory, such as Claude Tag and Claude Science. By default the control is on, leaving each user in charge of their personal memory settings. It sits in Organization settings > Capabilities as the "Generate memory from chat history" toggle.